**What counts as "approving again" in Linked billing, and does it always end the same way?**

A repeat approval in Claude Platform's Linked billing (beta) occurs when your app sends a customer to approve for a user profile that already has a connection, the link between that profile and their Claude organization. The outcome varies. The code exchange that follows depends on both the connection's scopes and the new approval's scopes:

- `billing:attribution` again returns the same connection ID and a new access token.
- `billing:attribution offline_access` again returns `invalid_grant` and leaves the connection as it was.
- Different scopes end the earlier connection and its OAuth tokens, and make a new connection with a new ID.

Compare the two sets of scopes before you send a linked customer back.